**Should my on-call alert fire for `model_binding_mismatch` and `organization_binding_mismatch`? I can't tell if they're bugs in our code.**

Neither is yours to fix. Both are reasons on `thinking_dropped` entries in the `input_transformations` array, which the Claude API returns when you send the `thinking-binding-controls-2026-08-01` beta header.

`model_binding_mismatch` means the model handling this request can't read thinking blocks from the model that produced the block. Keep sending the whole conversation as before.

`organization_binding_mismatch` means the block was produced by another account, so the API dropped it.

The reason that does point at your code is `prefix_binding_mismatch`, which says the content before a thinking block changed, so that one is a better target for the alert.